**How do Rhizome AI's South Korea, Brazil and Taiwan datasets differ in content?**

All three are in the group of additional databases that Rhizome AI's Claude Marketplace listing offers to Enterprise accounts, translated to English, but the named contents vary. South Korea's MFDS data covers reviews, drug/biologic/device regulations, guidance, notifications and clinical trials. Brazil's ANVISA data covers guidance, legislation, clinical research guidance and CONEP resolutions. Taiwan's TFDA/CDE data covers guidance, announcements, drug safety communications, regulatory notices and drug/device laws. Guidance is common to all three. Among them, Rhizome lists reviews only for the MFDS and drug safety communications only for the TFDA/CDE.